An 800-token set of instructions is worth marking for Claude prompt caching only where the model accepts a prefix that short. Among Sonnet and Haiku models, those are Claude Sonnet 5.6, Claude Sonnet 5.5 and Claude Haiku 5.5, at 512 tokens (verify this in the prompt caching docs first). Growing the prefix to 1024 tokens brings in Claude Sonnet 5, Sonnet 4.6, Sonnet 4.5 and Sonnet 4. Haiku 3.5 joins at 2048 and Haiku 4.5 last, at 4096. These cutoffs are the models' minimum cacheable prefix lengths.